When a four-minute test run is over, the application has to hand Claude the outcome and close the open call. With async tools on the Messages API (Claude Opus 4.8 and newer models), one block does both jobs. The application reuses the ID from the `tool_use` block that started the run, puts the outcome in `content`, and leaves off `status: "running"`, which would keep the call open. A block built this way is the call's final result.

```json
{ "role": "user", "content": [
  { "type": "tool_result", "tool_use_id": "toolu_01", "content": "227 passed, 1 failed: test_login" }
] }
```

If Claude had called `wait`, the message also answers that call.